**Q: I've got a folder of budgets and decks in mixed formats, some .xls and .ppt, a few .xlsm. I assumed Claude only handles .xlsx and .pptx. Is that so?**

No, the list is wider than that. According to Anthropic's Claude product overview page, Claude can understand Excel spreadsheets in three formats: .xlsx, .xls and .xlsm. For presentations, it can understand PowerPoint files in two formats: .pptx and .ppt. Every extension in your folder therefore appears on Anthropic's list of file types that Claude can understand, the .xls and .xlsm budgets as spreadsheets and the .ppt decks as presentations.